Ninety-four problems out of 100 were solved whether Claude Fable 5.1 could produce 16,384 tokens in a turn or 64,000. Anthropic got that result on August 26, 2026, with the model at its default effort and one run for each limit, which shows that a low output cap does not hurt on every workload. The problems were a subset stratified from a 482-problem set of SWE-bench Pro, so the score should not be set against results for the larger set.